**Q: My prefix_diff.py run shows MATCH with "replayed thinking blocks in the later request: 0". That proves my Claude API harness keeps its reasoning valid, right?**

It doesn't. Preserved thinking, on models such as Claude Fable 5.1 and Claude Haiku 5.5, verifies each replayed `thinking` block against the conversation that produced it. The line `replayed thinking blocks in the later request: N` counts how many such blocks the second request of the pair sent back. With N at 0, no block was available to check, so that pair is no evidence about preserved thinking either way. A zero is common on the first pair of any conversation, and also for harnesses that strip thinking before resending. Draw conclusions from pairs where N is above 0.